**Q: Members are connected to Microsoft 365 in Claude Desktop, but one of the connector's tools comes back with a permission error. What's the right sequence to fix that?**

In Claude for Government, that error means the Microsoft Graph permission the tool depends on hasn't been approved on your Microsoft Entra app registration. There are three steps, in this order. Add the permission under the registration's **API permissions**. Select **Grant admin consent** again so the approval covers the new permission. Finally, select the same permission under **Access** on the **Microsoft 365** card on the Config page. For example, if Claude can't create calendar events, the permission to take through those steps is `Calendars.ReadWrite`, which covers creating, updating, deleting, and responding to events.